The root-cause-capa skill in Anthropic's Claude for Manufacturing plugin directs Claude not to stop at a symptom but to keep pushing until it reaches something a system-level change could prevent. The skill draws the line this way: a symptom identifies who to talk to, whereas a root cause identifies what to change so the problem cannot happen again. That second kind of answer is what D7, the Prevent recurrence discipline of the 8D problem-solving report, depends on.